A graduate student is comparing how open source communities make decisions. She has chapters on several established projects and wants to know whether the Model Context Protocol (MCP) designed its arrangements from scratch or looked to earlier examples.

SEP-932, the Specification Enhancement Proposal on MCP governance created on 2025-07-08, answered this in its rationale. The model it proposed drew inspiration from successful open source projects like Python, PyTorch and Rust. Its key design decisions were a hierarchical structure of roles, membership tied to individuals instead of companies, and the SEP process for protocol changes.

In her thesis she can list Python, PyTorch and Rust as the named influences on MCP governance and cite SEP-932 with its date. She should describe it as the design accepted at the time, because SEP-932 is Final and does not reflect changes made after finalization.